A local port that feeds events to Claude can be reached by other machines and by web pages open on the same machine. Browsers put `Origin` on a POST or a cross-site read, and DNS rebinding leaves a non-local `Host`, so the example webhook channel for Claude Code (TypeScript, research preview) refuses either with 403 and answers anything other than POST with 405:

```ts
const local = /^(localhost|127\.0\.0\.1)(:\d+)?$/i.test(req.headers.get('host') ?? '')
if (!local || req.headers.has('origin')) return new Response('forbidden', { status: 403 })
if (req.method !== 'POST') return new Response('POST only', { status: 405 })
```

Other machines are kept out by passing `hostname: '127.0.0.1'` to `Bun.serve`, which listens on port 8788 or any other open port.